`last_id` is a field in the response of the Claude API's List Workspace Members endpoint. It holds the last ID in the `data` list, the array of members on the current page, and its type is string or null. Passing it as the `after_id` query parameter fetches the next page:

```
GET /v1/organizations/workspaces/{workspace_id}/members?after_id={last_id}
```